The head of a small consultancy wants a single place for her staff's AI work and is curious about the thinking of the people who make such products. Genspark is an all-in-one AI workspace for business, and Anthropic's Problem Solvers page explains the belief behind it.

Kay Zhu, Genspark's co-founder and CTO, built it on the idea that AI should free people to follow their heart. The page says he is living that belief at home: his teenage son is studying commercial dance instead of computer science, with Zhu's full support. Genspark is his attempt to make the same thing possible at scale. Zhu also believes that in a market moving this fast, where anyone can build, the team is what makes the difference.